Aborting a Python agent on its first tool error means raising an exception before the beta tool runner in the Claude SDK forwards the results. Merely logging the error would let Claude deal with it. The pending results form a user message dict with a `content` list, and failed blocks have a true `is_error`. You obtain that dict from `generate_tool_call_response()`. In this example, `my_tool` is a tool you have defined.

```python
runner = client.beta.messages.tool_runner(
    model="claude-opus-5-6",
    max_tokens=1024,
    tools=[my_tool],
    messages=[{"role": "user", "content": "Run my_tool with the query 'hello'."}],
)

for message in runner:
    tool_response = None
    if message.stop_reason == "tool_use":
        tool_response = runner.generate_tool_call_response()
    if tool_response is not None:
        for block in tool_response["content"]:
            if block.get("is_error"):
                raise RuntimeError(f"Tool failed: {json.dumps(block['content'])}")
    print(message.content)
```